Marisol runs a small web shop and keeps pasting the same long instructions into Claude whenever she wants a routine job done, because she isn't sure Claude will pick the right procedure. In the Code tab of the Claude Desktop app, skills cover this. A skill extends what Claude can do, and Claude loads one automatically when it is relevant to the request, so often she doesn't need to do anything special. When she wants a particular skill to run for certain, she can invoke it directly in either of two ways. Typing `/` in the prompt box brings up the available entries. Alternatively, she clicks the **+** button and selects **Slash commands** to browse the list with the mouse.